**Q: I assume the law-student plugin's session skill spreads its questions evenly over a subject's subtopics no matter how I did before. Correct?**

Not when you have a study plan on file. The `session` skill in Anthropic's claude-for-legal law-student plugin loads this file if it exists:

```
~/.claude/plugins/config/claude-for-legal/law-student/study-plan.yaml
```

It then reads `session_history`, the record of earlier sessions, for the subject that you asked about. The skill uses that history to weight subtopics toward the areas where you have been weak. The step is conditional: it applies only when `study-plan.yaml` is present.